**Q: I'm writing up our Claude API cost review. I assume the plan only needs the ideas we're going ahead with, so can I drop the ones we rejected?**

Keep them. The cost profile and plan from a Claude API cost-optimization pass (the `/claude-api cost-optimize` workflow) records the levers, meaning individual cost-reduction techniques, that were deliberately skipped, along with the reason for each. That includes any lever dropped because it isn't available on your platform. The record exists so that the next person to review spend doesn't argue the same points again.

The rest of the document holds the starting assumptions (scope, quality bar and baseline), the token profile showing where the spend goes, and the chosen levers, each with the measured expectation it carries.